An operator who fronts an MCP (Model Context Protocol) server with HAProxy, NGINX, Cloudflare, F5 or Envoy/Istio already has a load balancer that can route on HTTP headers. Rate limiting is nearly as well covered, at 9 of 11 popular solutions, while most observability products can read data out of headers. This breadth of support is the evidence cited for mirroring request fields into headers on the Streamable HTTP transport in SEP-2243, created 2026-02-04. That proposal is Final and kept as a historical record, so later protocol changes appear in the current specification instead.